**Is compaction the only kind of context edit in the Anthropic Go SDK, or can I clear things like thinking?**

There are two other edit types. `BetaClearToolUses20250919EditParam` clears old tool results, and `BetaClearThinking20251015EditParam` is the edit for clearing thinking. Like compaction, they are beta features of the Claude API, configured through `ContextManagement.Edits` on `anthropic.BetaMessageNewParams` and sent with `client.Beta.Messages.New`.

Watch the beta value, because it differs. Compaction uses `compact-2026-01-12`, which is not the beta for these two. Both clearing edits need this one:

```go
Betas: []anthropic.AnthropicBeta{"context-management-2025-06-27"},
```

If you start from a working compaction request and swap in a clearing edit, change the `Betas` line at the same time.